The founder of a knitting-pattern converter clicked the submit button, saw a pop-up, closed it to take a call, and has been waiting for a decision ever since. Nothing was submitted.

Publishing a Linked billing app (Claude Platform OAuth, currently in beta) takes two clicks on **Submit for review** in the Claude Console. The first is on the app's page, and it works only after unsaved changes on the app's tabs are saved. That click opens a dialog box, which can display up to three things: **Prove your domain**, where she adds a DNS TXT record, clicks **Check**, and continues once it reads **Proven**; **Include your connectors**; and a checkbox for the Linked Billing Beta Terms, labeled there as the Linked Billing Terms. The second **Submit for review** closes out the dialog, and the app's status then reads **In review**.